# Engineer's checklist: CA fingerprints to hand the Owner after an MCP tunnel leak

In Claude Enterprise, the response to a leaked MCP tunnel token is split by role. An Owner or Primary Owner works on the tunnel's page (**Organization settings > Tunnels** in claude.ai), and the engineer running the tunnel stack does the remaining steps. One of those is listing the certificate authorities (CAs) that belong on the tunnel.

**Conventions, unless a step overrides them**
- Helm commands use `values.yaml` and the name `mcp-tunnel`.
- An install with another install name substitutes that name for `mcp-tunnel` in every step and command.
- Docker Compose commands run in the install's deployment directory.
- Argo CD and `kubectl apply` (including Kustomize) use the Helm instructions where the tool has none of its own.

**Fingerprints to print**
- One per install, stopped installs included, as well as installs sharing a cluster or host.
- On Helm, use each install's own name and cluster context. On Docker Compose, use its own deployment directory.
- An added host uses its first host's CA.

**Fingerprints to add, with the Owner's help**

The proxy can use an old CA that the command doesn't print.
- Add the old fingerprint from records when a CA replacement failed or is unfinished, or a CA was lost, and a proxy (an added host's included) might still serve the old server certificate.
- Add it also when an install that has ever connected to this tunnel prints nothing, or prints a fingerprint that the Owner can't find under **Certificates**.
- Add the new CA's fingerprint when the team returned to the old CA and any proxy, again including one on an added host, might still serve a certificate from the new one.